The messages endpoint for local sessions in the Compliance API depends on the encryption key when an organization uses customer-managed encryption keys. Such organizations receive local session transcripts, meaning transcripts of sessions on users' machines, as usual. During any period when the key cannot be used, the endpoint responds with 503 Service Unavailable in place of transcript content. Session metadata continues to be listed throughout that period.